To move quickly, a developer of a chess-coaching app on Claude Platform creates a key named "temp" in the studio's cloud account. The idea is to connect it today, have it cover last season's stored data, and swap in a proper key later.

Customer-managed encryption keys (CMEK), which let Anthropic encrypt certain data at rest with a customer-held key, break that plan in two places. Once a key is attached, it can't be removed or replaced, so the placeholder would be the key the studio keeps. The key also protects only data written after it takes effect, which leaves last season's data outside it.

The developer should create the intended long-term key first, in AWS KMS, Google Cloud KMS, or Azure Key Vault, and attach that one. The customer can still rotate an attached key.